# Create Bundle Domain (Claude API, beta)

Create Bundle Domain is the beta Claude API endpoint `POST /v1/organizations/claude_tag/bundles/{bundle_id}/domains`. It adds a Bundle Domain, which is a network rule that allows or blocks requests in the sessions that can use a Claude Tag Bundle. The rule has two limits. In an Anthropic-hosted environment, it does not apply to Claude's fetch tool, or to API requests and Git operations on GitHub. A block can also be overridden by a Bundle attached closer to the channel.

```bash
curl https://api.anthropic.com/v1/organizations/claude_tag/bundles/$BUNDLE_ID/domains \
    -H 'Content-Type: application/json' \
    -H 'anthropic-version: 2026-10-21' \
    -H 'anthropic-beta: experimental-claude-tag-2026-10-21' \
    -H "Authorization: Bearer $ANTHROPIC_API_KEY" \
    -d '{
          "action": {"type": "allow"},
          "match": {"hosts": ["example.com"]}
        }'
```